A support engineer reading a bug report saw two different numbers quoted for the Claude Agent SDK for Python and could not tell which one described the library. Both were valid, because the project tracks two separate version numbers.

The SDK version is the library's own, and it is stored in `pyproject.toml` and `src/claude_agent_sdk/_version.py`. The bundled CLI version belongs to the Claude Code command-line tool shipped inside the package, and it is stored in `src/claude_agent_sdk/_cli_version.py`.

Both follow semver, written as `MAJOR.MINOR.PATCH`. Git tags use the format `vX.Y.Z`. A typical commit log after an automatic release shows the two numbers side by side, `2.1.25` for the CLI and `v0.1.25` for the SDK:

```
ccdf20a chore: bump bundled CLI version to 2.1.25
baf9bc3 chore: release v0.1.25
```